**Archive Federation Issuer and Archive Federation Rule**

Archive Federation Issuer and Archive Federation Rule are the Claude API endpoints that archive the two main resources of workload identity federation management. Each is a `POST` request to the resource's own path followed by `/archive`.

```
POST /v1/organizations/federation_issuers/{federation_issuer_id}/archive
POST /v1/organizations/federation_rules/{federation_rule_id}/archive
```

Both require an OAuth access token with the `org:admin` scope. As with the other Federation endpoints, Admin API keys are not accepted.